A landscaping firm's garden-design agent forwards only session activity to the team's monitoring, and the logs from its servers are discarded nightly. When a client's saved plant preferences fail to update, there is nothing to look at.

The monitoring is missing the right signal. On a self-hosted worker for Claude Managed Agents (beta), where a memory store failure appears depends on its kind:

| Failure | Where it shows up |
| --- | --- |
| Mount failure when a session is claimed | Worker log. The work item fails, and the session stays idle with no error event. |
| Sync failure | Worker log only. It isn't reported to the session. |
| Refused write to a read-only store | The agent receives a tool error. |

Two of the three kinds never produce an error on the session, so the firm needs to keep and watch the worker's log.